**Command reference: `cma-server sched` for workflow runs**

The `sched` command of `cma-server` lets an operator of self-hosted Claude Managed Agents inspect and stop workflow runs. A workflow run is the background execution of an agent-written script under dynamic workflows (beta). Waiting for one to finish can take time, since by default a run can last about a day and start 1,000 agents.

**Listing open runs.** The listing supplies the session ID and run ID that are needed to end a run.

On Kubernetes:

```bash
kubectl -n cma-server exec deployment/cma-server -- /usr/local/bin/cma-server sched -config /etc/cma-server/config.yaml runs
```

Substitute the earlier object names when the server values file sets `earlierNames: true`.

On Docker Compose, from the directory containing `docker-compose.yml`:

```bash
docker compose exec cma-server sh -ec '
  case "$(uname -m)" in x86_64) plat=linux_amd64 ;; aarch64) plat=linux_arm64 ;; esac
  exec "/opt/cma-server/bin/$plat/cma-server" sched -config /etc/cma-server/config.yaml runs'
```

The `case` statement selects the `linux_amd64` binary on `x86_64` and the `linux_arm64` binary on `aarch64`.

**Ending runs.** Keep the rest of the command on either platform and replace the word `runs`:

| Goal | Replacement |
|---|---|
| Stop a single run | `end-run <session-id> <run-id>` |
| Stop every run of a session | `end-run <session-id> --all` |

**Limits of `end-run`.** A run that has been ended cannot be resumed. The session's agent also remains able to start another run. To prevent that, save the files you need and then archive the session.

**Related setting.** If runs keep growing larger than you want, lower `workflows.max_agents_per_run` in the settings file and apply the change. It sets how many agents each new run can start.